EFS, offered by a platform to its customers, is a beta way to serve those who want Claude models that require 30-day data retention. The abbreviation stands for Enterprise Frontier Safeguards, and a platform here means a company that serves Claude to its own customers. Anthropic must approve the platform before it can make the offer. Eligible customers then use supported models, and their safety data is kept in a bucket held by either the platform or the customer.